**Does the recommended parallel-calls prompt include concrete cases, or only a general rule?**

I'm tuning a repository explorer on the Claude API. It mostly opens files and lists directories. I'm curious whether the stronger prompt speaks to that kind of work.

**Answer:** It covers both of those activities. The stronger system prompt for Claude 4 and later models, written inside `<use_parallel_tool_calls>` tags, contains two examples:

```text
For example, when reading 3 files, run 3 tool calls in parallel to read all 3 files into context at the same time. When running multiple read-only commands like `ls` or `list_dir`, always run all of the commands in parallel.
```

The first example maps 3 files to 3 simultaneous tool calls, so their contents arrive in context together. The second applies to read-only commands, and it says "always". This stronger prompt is the recommended choice when the default level of parallel tool use isn't sufficient.